# Code review: a polling loop for MCP Events

The pseudocode below was submitted for a client that uses the poll delivery mode of MCP Events, the Beta extension of the Model Context Protocol (MCP) for subscribing to upstream events. `call`, `sleep` and the other helpers stand in for the client's own functions.

```
loop:
    result = call("events/poll", {name, arguments, cursor: null})
    for event in result.events:
        log(event.data)
    sleep(1000)
```

**The cursor never advances.** A cursor marks a position in the event stream, and `null` means "start from now". Sending it on every call drops whatever happened between polls. Only the first call should use `null`; later calls send the cursor that the server returned. In poll mode the server holds no per-client state, so the client has to remember and store the position itself.

**The interval is hard-coded.** Each response has the form `{events, cursor, nextPollMs}`. Wait for `nextPollMs`, the server's recommended interval.

**Nothing reacts.** Each item is an occurrence, `{eventId, name, timestamp, data, cursor}`. It should be handed to the agent runtime, which decides what to do, for example starting a new agent turn.

**Discovery is missing.** Call `events/list` first. It returns each event type's `name`, the `inputSchema` that describes subscription arguments, the `payloadSchema` that describes `data`, and the `delivery` modes. A client may subscribe only through a mode that the event type lists, so poll has to be among them.

Revised version:

```
types = call("events/list")    # confirm the event type supports poll
cursor = load_cursor() or null
loop:
    result = call("events/poll", {name, arguments, cursor})
    for event in result.events:
        hand_to_agent_runtime(event)
    cursor = result.cursor
    save_cursor(cursor)
    sleep(result.nextPollMs)
```